**Q: I've run plenty of requirements workshops. For an agent use case, what format do Anthropic's forward deployed engineers use, and what should we measure while we're there?**

The forward deployed engineering (FDE) team suggests a series of deep-dive sessions that bring together business subject matter experts (SMEs) and engineers. In those sessions the team observes the workflow from end to end, capturing every step along with the systems and tools used. It also recommends recording baseline metrics: volume, cycle time, error rate, and whatever quality measure the team already uses. Those numbers become the value baseline for the use case. The sessions belong to Step 02, Discover the use case, in the FDE playbook for taking an agent to production.